**Combining class-based structured outputs with other output options in Java**

A developer who defines a structured output through a Java `Class<T>` may also want other output options alongside it. The Anthropic Java SDK gained a way to put the two together in release 2.54.0, dated 2026-08-13. The class that the release added for this purpose is `StructuredOutputConfig`.